# How to prepare for tearing down Claude Managed Agents with Terraform

These steps apply to the Anthropic Terraform provider on the Claude API, before you run `terraform destroy` on Managed Agents resources.

1. **Rescue deployments you still want.** Destroying an `anthropic_beta_agent` archives the agent for good, and its deployments are archived with it. Move any deployment worth keeping to a new agent first.

2. **Decide which schedules may end.** An `anthropic_beta_deployment` that is destroyed directly is also archived permanently, and its schedule stops as a result.

3. **List what will be deleted outright.** Environments (`anthropic_beta_environment`), vaults (`anthropic_beta_vault`), vault credentials (`anthropic_beta_vault_credential`) and memory documents (`anthropic_beta_memory`) are deleted, not archived. Destroying an `anthropic_skill` removes all of its versions together with the skill.

4. **Check the state of each memory store.** An `anthropic_beta_memory_store` is deleted unless it is archived.

5. **Verify your role if you use a login.** The login has only the rights of your own role. Destroying agents, deployments, vaults, vault credentials or environments takes a developer role or higher, as does creating or changing them. The role can be held in the organization or in the login's workspace, where Workspace Limited Developer also qualifies. A user or billing role lets you read those five kinds of resource, yet the API refuses to destroy them.

6. **Note the two special cases.** Skills are stricter: a login needs at least a developer role merely to read them. Memory stores and memories are looser and need no developer role from a login. If you authenticate with a personal key scoped to a workspace, your role still limits you, and that includes skills and reading environments.

7. **Look for deletion protection.** Some resources have it, on by default, and it makes `terraform destroy` stop with an error.